**Custom connectors: one per tunneled server**

A custom connector in claude.ai is required for every MCP server that sits behind a Claude Enterprise MCP tunnel, at a count of one connector per server. The count follows servers, not installs of the tunnel stack. When you deploy another install of a tunnel that already exists, go through your servers and pass over any that has a connector already. Only servers that still lack one need an Owner (Owner or Primary Owner) to add it.